People who opt into Model Context Protocol (MCP) meetings and notifications should find most of the content relevant, be able to contribute their experience and learn from others. Collaborative work toward concrete deliverables, meanwhile, calls for norms, expectations and single points of involved leadership. Meeting these two aims is the reason MCP Interest Groups and Working Groups exist under SEP-1302 (created 2025-08-05), which also saw them as a base for initiatives spanning groups, a calendar of live meetings being its example.